Nothing on the screen lets the builder of a museum audio-guide writer pick where her customers' requests will run. She also isn't sure which of her organization's workspaces would qualify.

For Linked billing (beta on the Claude API), in which customers pay through their own Claude organization, this setting is the OAuth app's default workspace. It appears only after an operator service account, the non-human account that bills linked customers, has been saved. Then, in the Claude Console:

1. On the app's **Client authentication** tab, under the operator service account, find **Default workspace for platform auth mode OAuth tokens** and click **Choose workspace**.
2. Select a workspace and click **Save**.

The workspace can't be archived, and the service account must be a member of it. The organization's built-in workspace named **Default** always qualifies, because every service account belongs to it.